`ant organization` is the `ant` CLI's entry point to the Claude Enterprise Plugins API, and the SDKs have a matching namespace whose spelling depends on the language. The general form, used in Python, is `client.organization`. C# and Go write `client.Organization`, Java and Rust write `client.organization()`, and PHP writes `$client->organization`. Both the SDKs and the CLI attach the `anthropic-version` header automatically.